`[runner:warn] could not access context source` is logged by a Claude Code self-hosted runner with no `checkout` hook when the git host refuses its access check for a repository the session only reads from. The runner skips that repository and starts the session on the remaining ones. With its own git credentials, it can skip when the repository isn't found, git has no credentials for the host, or authentication fails. With `--use-anthropic-git-proxy`, it skips on `access denied by the git proxy`, and the line says `blocked by the git proxy`. Self-hosted environments are in public beta on Team and Enterprise plans.